# Briefing: Reading a Claude Code Automation Recommendations Report

**Subject.** The claude-automation-recommender skill, in the claude-code-setup plugin of anthropics/claude-plugins-official, ends its three-phase workflow with a report. The skill does not create or modify files; users implement the recommendations themselves or ask Claude separately for help.

**Scope.** In Phase 3 Claude is instructed to keep each category to the 1-2 recommendations most valuable for that codebase and to skip categories that are not relevant.

**Layout.** A codebase profile comes first, giving the type, framework and key libraries. Every recommendation has a "Why" line. The report finishes with two offers: more recommendations for any specific category, and help setting up the ones listed.

**Where things go.** The template's MCP server entry installs context7 with `claude mcp add context7`. Skills are created at `.claude/skills/[name]/SKILL.md`, hooks belong in `.claude/settings.json`, and subagents in `.claude/agents/[name].md`.

**The Invocation line.** Each skill entry is marked User-only, Both or Claude-only, and these labels correspond to frontmatter settings:

- User-only: `disable-model-invocation: true`, for side effects like deploy, commit and send.
- Claude-only: `user-invocable: false`, for background knowledge.
- Both: the default, when neither setting is present.

**Acting on an MCP recommendation.** MCP servers are external tool integrations, and the skill adds setup tips for them. Checking `.mcp.json` into the repo gives the whole team the same servers, and the `--mcp-debug` flag helps identify configuration issues. The prerequisites it says to recommend are the GitHub CLI (`gh`) for native GitHub operations and the Puppeteer/Playwright CLI for browser MCP servers.